Freelance translator Yusuf juggles four clients, and the tasks he gives Claude have piled up into one jumble. He has started typing a client code at the front of every request and keeping a paper index beside his keyboard so that he can tell which job belongs to whom.

Projects in Claude Cowork address this kind of clutter. Cowork is the place to collaborate with Claude on shared workspaces and long-running tasks, and it lets users organize their tasks with projects. Yusuf could organize his Cowork tasks into projects along the lines that his paper index already follows, such as by client. The Claude Help Center explains the feature in the article "Organize your tasks with projects in Claude Cowork."